**Q: I'm new to the Claude API, and my team collects traces with OpenTelemetry. How do we tell Anthropic where to send our organization's spans?**

You register the receiving end as a telemetry destination. The Claude API's Telemetry Destinations endpoints, which are in beta, include a create call that registers an OpenTelemetry destination for the organization:

```
POST /v1/organizations/telemetry_destinations
```

The registration belongs to the organization, which is why the path starts with `/v1/organizations`. The endpoints that read, update, delete or test a single destination use the same path with the destination's ID added, as in `/v1/organizations/telemetry_destinations/{destination_id}`.